# Rollout checklist: shared plugins, sandbox, and plans in Claude Code

Use this checklist when giving a team one Claude Code configuration through its repository.

- [ ] **Create the file in the right place.** It goes at `.claude/settings.json` at the top of the repository. Committing it is what gives every clone the same permissions, hooks, and plugin marketplace.
- [ ] **Add the keys.**

```json
{
  "extraKnownMarketplaces": {
    "acme-tools": {
      "source": {
        "source": "github",
        "repo": "acme-corp/claude-plugins"
      }
    }
  },
  "enabledPlugins": {
    "code-formatter@acme-tools": true
  },
  "sandbox": {
    "enabled": true,
    "filesystem": { "allowWrite": ["/tmp/build"] },
    "network": { "allowedDomains": ["registry.npmjs.org", "*.example.com"] }
  },
  "plansDirectory": "./plans"
}
```

- [ ] **Confirm the marketplace entry.** `extraKnownMarketplaces` registers `acme-tools`, backed by the GitHub repository `acme-corp/claude-plugins`. The `enabledPlugins` key then enables `code-formatter` from that marketplace.
- [ ] **Tell teammates about two manual steps.** Each person must trust the repository folder itself, not only a parent folder, before the marketplace entry takes effect. A plugin from an external source such as a GitHub repository also needs a one-time install by each person.
- [ ] **Fit the sandbox to your build.** The block above sandboxes commands while leaving `/tmp/build` writable and pre-allowing `registry.npmjs.org` and `*.example.com`. Replace the path and domains with your own.
- [ ] **Decide where plans live.** Pointing `plansDirectory` at `./plans` keeps Claude Code's plan files within the repository.